A maintainer responsible for a bank's original codebase assumes that the panel lighting up on each read and write will also stop an agent from editing the old files. It will not. The live progress pane of the Code Modernization plugin, early access in Claude Code, only watches: it does not block or rewrite any edit or command. What keeps the legacy source read-only is the workspace's own permission rules, with this one denied:

```
Edit(/legacy/**)
```

The maintainer should confirm that the rule is in place, whether or not the pane is on screen. The plugin's README describes the setup under "Set it up so it runs smoothly".